A developer who wants Claude to compute over fresh search results, without maintaining a sandbox on the client, can rely on a Claude API tool that runs code server-side. The typical flow has three steps: a search, a code run, and optionally another search when the analysis reveals that something is missing. The tool doing the server-side work is code execution, and this search-then-compute flow is what pairing it with the web search tool normally produces.